Now and then the last step of a city-transit helpline's deploy job fails with a rejected push. It happens when a teammate merges something while the job is still updating agents.

The job runs `ant apply`, the `ant` CLI command (version 1.30.0 or later) that syncs Claude API resources with files, then saves `claude-lock.json`, the lockfile of resource IDs. Since `main` can move during the apply, the GitHub Actions step should rebase before pushing:

```bash
git diff --quiet claude-lock.json && exit 0
git config user.name "github-actions[bot]"
git config user.email "github-actions[bot]@users.noreply.github.com"
git commit -am "Update claude-lock.json [skip ci]"
git pull --rebase
git push
```

The first line exits early when the lockfile is unchanged. One precondition applies: this step commits changes only to a lockfile that Git already tracks. Run the first `ant apply` on a local machine and commit `claude-lock.json` before turning the workflow on.